**Letting Claude edit its configuration folder for one Claude Code session**

To let Claude keep editing files under `.claude` during a session, look at the permission prompt itself, since allow rules in settings files don't pre-approve these protected writes. In permission modes that prompt, the choice depends on the folder. A write under `~/.claude/` can offer "Yes, and allow Claude to edit files in its ~/.claude folder for this session". A write under the project's `.claude/` folder can offer "Yes, and allow Claude to edit files in this project's .claude folder for this session".